Tomasz has bought flour from the same mill for years, and he wants any order email from his bakery to sound like him. The inventory-planner skill in Anthropic's small-business plugin tells Claude to draft vendor emails in the owner's voice, using the plugin's shared voice profile.

If no profile exists yet, Claude follows that file's "When there is no sample" instruction and asks for three emails the owner has already sent a supplier. Tomasz could share three past messages to the mill or another vendor. If he would rather not, Claude writes the email plain and neutral and says that it is not in his voice. The skill closes off the remaining option with one sentence: "Never invent a personality for someone's vendor relationship." Whichever path applies, the email waits for Tomasz's explicit yes before it goes out.